**Memo to a new teammate: why our cooking assistant sends ingredients as custom content**

You asked why the ingredient list is not sent to the Claude API as plain text. With citations enabled, the API cuts plain text and PDF documents into sentences, and an ingredient list is not made of sentences. A custom content document gets no additional chunking, which is why it fits lists, transcripts, special formatting and finer-grained citing. Each text block we pass is one chunk, the smallest piece Claude can cite, so we put one ingredient in each block.

Here is the call in the Python SDK:

```python
client = anthropic.Anthropic()

response = client.messages.create(
    model="claude-opus-5-6",
    max_tokens=1024,
    messages=[
        {
            "role": "user",
            "content": [
                {
                    "type": "document",
                    "source": {
                        "type": "content",
                        "content": [
                            {"type": "text", "text": "500 g bread flour"},
                            {"type": "text", "text": "7 g dried yeast"},
                        ],
                    },
                    "title": "Country loaf ingredients",
                    "context": "Quantities for one loaf",
                    "citations": {"enabled": True},
                },
                {"type": "text", "text": "How much flour do I need?"},
            ],
        }
    ],
)
```

Inside `source`, the word `content` does two jobs: it is the value of `type`, and it is the name of the field that holds the blocks. That repetition is correct. The `context` string describes the document and will not be cited from, so never put a quantity only there.

A citation into such a document has the type `content_block_location`. One that reports `"start_block_index": 0` and `"end_block_index": 1` refers to the flour line alone, because counting begins at 0 and the end value is excluded. Merging both ingredients into a single block would make that whole block the smallest thing available to cite.